# Worked example: Excel closes while Claude is running a tool

Priya builds a forecast with Claude for Excel. Last week she asked Claude to turn on session logging, which is off by default and can also be enabled in the add-in's settings. The setting is saved in local storage and not in any workbook, so it is active in this workbook as in every other one she opens with the same browser profile.

**During the session.** The first tab is `Claude Log`. Each exchange adds a row with the date, a summary of what she asked, what Claude did, and the result. At 10:00 Claude starts a tool call, and the add-in keeps a crash-detection record for it in the on-device store `claude-office-inflight`. The record would normally be deleted when the call ends, but Excel closes first.

**At 10:30.** Priya opens a Claude for M365 pane that uses the same store. It finds a record from a call that began more than 10 minutes ago, sends a usage event for it, counts it in a metric, and deletes it.

**What the reports add.** Both name the Office app that ran the call and the tool (or a fixed label in place of its name). Both say whether an extra protection for the scripts Claude runs was on for the pane, and whether the build that found the record also started the call: yes, no, or unknown. The metric gives elapsed time as a range. The usage event gives the exact time plus one of six ranges, the app's version, and the IDs of the pane and conversation. The workbook's path is in neither.

**Before sharing.** Priya turns logging off, but `Claude Log` stays and would travel with the file like any sheet. She deletes it by hand.